Grep is how the maintainer of a Claude-powered escape-room hint bot currently finds out what a tuning session altered. He would prefer to know beforehand, because the puzzle answer file sits beside the prompt.

An eval hill-climbing loop (repeated rounds of running the eval, changing the app and rerunning) puts its boundaries in a scope table before any file is touched. The table has two columns, "will change" and "won't touch," and its entries come from what he already agreed was in scope. For his bot it could read:

| will change | won't touch |
|---|---|
| system prompt | puzzle answer file |
| tool descriptions | grading script |

A single glance shows him which files and knobs are in play. The table is one piece of the plan that needs his clear yes before the loop starts.